**As an organization developer on Claude Platform, can I create a service account key myself? And how do permissions work in the default workspace, where I can't find a member list?**

Service account keys are limited to organization admins, so you'll need to ask one to create it for your workload. What you can create yourself is a personal key scoped to the organization, which is open to both organization developers and admins.

The default workspace really has no member list. For that reason, organization developers and admins are able to create personal keys and legacy workspace keys there. An organization admin can still block this through the key creation settings on the Claude Console's Security page.